**Worked example: running and grading one search question**

The Claude Cookbook's agentic search harness (Messages API, Python SDK beta stream, `MODEL = "claude-sonnet-5-5"`) was run on a demo question asking which CEO of the four largest US banks by total assets had served longest as of Q1 2024.

```python
result = sample(SAMPLE_QUESTIONS[0]["problem"])
grade = grade_response(client, GRADER_MODEL, SAMPLE_QUESTIONS[0], result["text"])
```

The function `sample` drives the question to completion, and `grade_response` scores it.

**The run.** Behind one `stream()` call, Claude wrote and executed search code repeatedly on the server. The whole question fit into turn 0 and ended with `end_turn`. The recorded figures were 4 code-execution tool calls, 56 seconds, 130 input tokens, 3,842 output tokens and 39,703 cache-read tokens.

**The extraction.** The response text included an opening plan and a summary of findings about each bank. Grading that material would inflate false positives and false negatives alike, so only the `<result>` content counts. The `extract_result_tag()` helper yielded an answer naming Jamie Dimon of JPMorgan Chase.

**The judgment.** A judge model is given the question, the correct ("gold") answer with its type, and the extracted answer, each inside XML tags, and is told that the wording need not match exactly. Its reply must follow this layout:

```
<evaluation>
<explanation>one sentence</explanation>
<correctness_details>
<item answer="expected_item_1" correct="true|false"/>
</correctness_details>
<excessive_answers>
<item>extra_item_if_any</item>
</excessive_answers>
</evaluation>
```

Each expected item gets one true-or-false entry, and answers absent from the gold list go under `<excessive_answers>`. Precision, recall and F1 come from the items found and the extras listed. For this question all three were 1.00.